**Cloud platform clients in the Anthropic PHP SDK**

Claude can be reached through several cloud platforms, and the Anthropic PHP SDK gives each one its own client class. Google Cloud and Amazon Bedrock each have two classes, so the class name depends on which variant you use as well as on the vendor.

| Platform | Client class |
|---|---|
| Claude Models on Google Cloud (Google managed) | `Anthropic\Vertex\Client` |
| Claude Models on Google Cloud (Anthropic managed) | `Anthropic\GoogleCloud\Client` |
| Amazon Bedrock (`bedrock-mantle`) | `Anthropic\Bedrock\MantleClient` |
| Amazon Bedrock (`bedrock-runtime`) | `Anthropic\Bedrock\Client` |
| Claude Platform on AWS | `Anthropic\Aws\Client` |
| Microsoft Foundry | `Anthropic\Foundry\Client` |

Three of these classes are created through static factory methods, meaning methods called on the class itself that return a client. The Google managed client, `Anthropic\Vertex\Client`, uses `::fromEnvironment()`. The Microsoft Foundry client, `Anthropic\Foundry\Client`, uses `::withCredentials()`. The `bedrock-runtime` client, `Anthropic\Bedrock\Client`, which serves the `InvokeModel` API, accepts either `::fromEnvironment()` or `::withCredentials()`.

```php
$googleManaged = Anthropic\Vertex\Client::fromEnvironment();
$bedrockRuntime = Anthropic\Bedrock\Client::fromEnvironment();
```

The remaining three are built with `new` and a named argument. `MantleClient` takes `awsRegion`, while `Anthropic\Aws\Client` and `Anthropic\GoogleCloud\Client` take `workspaceId`, which an environment variable can supply instead. Those two workspace-based clients are in beta.

All six classes belong to one library, published on Packagist, the PHP package registry, as `anthropic-ai/sdk`. Its code lives in the GitHub repository `anthropics/anthropic-sdk-php`.